Level 1 of the slash command testing guide in Anthropic's command-development skill (plugin-dev plugin) is called syntax and structure validation. It covers three things about a Claude Code slash command file: the syntax of its YAML frontmatter, which is the settings block at the top of the file, its Markdown format, and its location and name. The guide's examples use a `.md` file in the `.claude/commands/` directory, such as `.claude/commands/my-command.md`.